**Reading raw-schema JSON in Ruby: strings or symbols?**

*With the Claude Ruby SDK, I plan to find the block where `type == "text"`, then read `contact[:name]`. Right?*

You have the two reversed. The content block's type is the symbol `:text`, while the parsed result has string keys. After a structured outputs request, where Claude's response follows the raw JSON schema you supplied, pick out the text block and parse it yourself:

```ruby
text = response.content.find { it.type == :text }.text
contact = JSON.parse(text)
p contact
```

For a schema with four contact fields, the printed hash looks like this:

```text
{"name" => "John Smith", "email" => "john@example.com", "plan_interest" => "Enterprise", "demo_requested" => true}
```

Look values up with strings, as in `contact["name"]` or `contact["demo_requested"]`.